An organization owner on a Claude Team or Enterprise plan who wants to bring drug discovery data to the team starts in Admin settings > Connectors. From there the owner clicks "Browse connectors", picks "ChEMBL", and finishes with "Add to your team". What this sequence adds is the ChEMBL connector, the integration between Claude and the ChEMBL database of bioactive molecules, targets, and activity measurements.